While her trial prompts are still running, a data analyst wonders how anyone will put numbers on the output of the spreadsheet-cleaning skill she is building with Claude. The `skill-creator` skill, from the skill-creator plugin in anthropics/claude-plugins-official, assigns that job to the waiting time.

It tells Claude to draft some quantitative evals, meaning tests that measure the skill's results in numbers, while the test runs happen in the background, if none exist yet. If evals already exist, Claude can use them as they are or modify them when it feels something needs to change. In either case Claude then explains them to the user: the new ones it drafted, or the ones that were already there. The analyst has none, so Claude drafts them during the runs and walks her through them.